Wander.md is a plugin in the Claude marketplace, listed at claude.com/marketplace/plugins/wander-md. Its listing sums up the plugin's job in one line: "Search, read, create and edit notes in Wander." The page carries an "Add to Claude" link, which is how a person brings the plugin into Claude so that those four actions on Wander notes become available.